`managedMcpServers` in `managed-settings.json` can hold a single entry. The example below gives every Claude Code user one HTTP MCP (Model Context Protocol) server. The object key `search` is the server's name, `type` is `http`, and `url` is the required `https://` address. The setting works only in managed settings and requires Claude Code v2.1.259 or later.

```json
{
  "managedMcpServers": {
    "search": {
      "type": "http",
      "url": "https://search.example.com/mcp"
    }
  }
}
```